Whenever Noor's key-editing script fails, it prints only "400" or "403". She automates infrastructure for an online furniture retailer and cannot tell one failure from another by the number alone.

More detail is in the response body. Update API Key, the beta Claude API endpoint `POST /v1/organizations/api_keys/{api_key_id}`, has its own error codes, and each appears as the value of `error.details.error_code`. Noor's script should parse the JSON and read that field. The endpoint-specific codes are `org_api_key_limit_exceeded` and `workspace_api_key_limit_exceeded` with status 400, and `api_key_requester_unconfirmed` and `sandbox_egress_restricted` with status 403. Those four are not the whole list of possible failures: like any method, this one can also return the Claude API's general HTTP errors, so her script needs a fallback branch too.